If tools in a Claude API request stream unbuffered, unvalidated input even though none of them sets `eager_input_streaming`, look at the request headers. A beta header enables fine-grained tool streaming for tools where that field is unset, and the per-tool field is its replacement. The header in question is `fine-grained-tool-streaming-2025-05-14`; the same effect comes from setting the field to `true` on individual user-defined tools.